**I assume Adaption's Invent feature needs a few sample rows from me before it can generate anything. Is that so?**

No, Invent needs no seed data. It is the feature of the Adaption plugin for Claude that generates a synthetic dataset from a natural language description, so you describe the data you want in plain words and supply no starting examples. The plugin's Claude marketplace listing gives this example prompt: "Generate 1,000 customer service examples with Invent". Generation is one of the operations that spends Adaption credits, and it supports an estimate mode, so Claude can show the cost before the generation launches.